**I always thought a Claude response was either text or a tool call. If the stop reason says `tool_use`, the content is just the call, isn't it?**

A Claude API response that stops with `tool_use` can hold a text block alongside a tool use block. The Claude Cookbook's traditional tool calling baseline, run on `claude-sonnet-4-6`, shows this. Asked which engineering team members exceeded their Q3 travel budget, the model's first response had two blocks. Block 1 was a short text saying it would start by getting the list of engineering team members. Block 2 was a call to the `get_team_members` tool with input `{"department": "engineering"}`, an ID starting with `toolu_`, and its caller displayed as "model (direct)". The Cookbook's Python loop goes through `response.content` and checks each block's type before running a tool.